A product owner for a tutoring app wants to know how her organization's Claude API tokens split between fresh input, generated text and input served from the cache. Her developer has been tallying numbers from application logs.

The Messages Usage API, part of Anthropic's Admin API at `usage_report/messages`, reports these counts directly. Its response lists time buckets under `data`, and each entry in a bucket's `results` has three fields for them: `uncached_input_tokens`, `output_tokens` and `cache_read_input_tokens`. This Python snippet totals them, with `response` as the parsed JSON from a request made with an Admin API key (`sk-ant-admin...`):

```python
uncached = output = cache_reads = 0
for bucket in response.get("data", []):
    for result in bucket["results"]:
        uncached += result.get("uncached_input_tokens", 0)
        output += result.get("output_tokens", 0)
        cache_reads += result.get("cache_read_input_tokens", 0)
```

Tokens spent creating cache entries are not among these three. They appear separately in each result's nested `cache_creation` object.